Priya, a freelance translator, subscribed to Claude Pro last week. She doesn't remember typing in a separate address for invoices, and she wonders whether she skipped a step and which location her taxes are based on.

She didn't miss anything. On Claude Pro, Max and self-serve Team plans, the billing address is automatically set to match the billing address of the payment method. The address attached to the card that Priya paid with is the one on her Claude account, and that address determines how taxes on her purchases are calculated.

If it needs correcting, she goes to Settings > Billing and clicks "Update" to the right of her current payment method. If she ever needs a billing address that differs from the payment method's address, she has to contact Anthropic's Support team with documentation verifying her primary business location.